Downloading invoices, receipts and billing statements from a customer portal, searching public records and trademarks, taking website screenshots, and pulling live data from web apps are typical web chores. Others include research across many sources, extracting data behind logins and navigation, scraping public social media profiles and posts, and scraping tables, app reviews and local businesses for lead generation. Every one of these appears as a common use in the Claude marketplace listing for TinyFish.